# SDK-only applications in the Python Agent SDK

An SDK-only application defines everything programmatically and opts out of filesystem settings by passing `setting_sources=[]`. In the Python Agent SDK, subagents then come from the `agents` option and permission rules from `allowed_tools`:

```python
from claude_agent_sdk import AgentDefinition, ClaudeAgentOptions

options = ClaudeAgentOptions(
    setting_sources=[],
    agents={
        "code-reviewer": AgentDefinition(
            description="Reviews code changes",
            prompt="You are a code reviewer. Report issues in the diff.",
        ),
    },
    allowed_tools=["Read", "Grep", "Glob"],
)
```

The empty list takes effect only in releases newer than Python SDK 0.1.59, and managed policy still loads independently of it.